A platform engineer at a game studio operates the studio's own machines that run Claude Code jobs, rather than using hosted ones. Long ago someone added a setting to them that switches off checks on the server. He wants to know what these machines need so that auto mode keeps working.

Anthropic's December 18, 2026 notice lists two steps for self-hosted runners. First, update to Claude Code 2.1.345 or later. Second, remove this setting so that actions aren't blocked:

```
CLAUDE_CODE_AUTO_MODE_SERVER=0
```

Both steps follow from the change on February 16, 2027, when auto mode will require server-side safety checks and client-side checks will stop working. Updating alone is not enough on a self-hosted runner; the setting has to go too. Anthropic refers operators to its runner guide.